A developer-tools lead is deciding how to package his group's customizations for their coding assistant, and he wants to pick a format that the vendor intends to keep using. Anthropic addressed this when it announced Claude Code plugins on October 9, 2025. It wrote: "Moving forward, plugins will be our standard way to bundle and share Claude Code customizations." The company added that it would continue to evolve the format as it adds more extension points. At that date, the extension points that a plugin could package were slash commands, subagents, MCP servers, and hooks. For the lead, a plugin is the format Anthropic named as its standard, and he should expect that format to change as new extension points arrive.